A management consultant is drafting a strategy deck for a manufacturing client whose only automation effort is a small trial in one department. The client's chief executive has asked which direction other companies are heading.

The 2026 State of AI Agents Report offers a three-part answer. Drawing on a survey of over 500 US technical leaders that Anthropic ran with the research firm Material, the report describes AI agents, software that reasons, decides and acts autonomously, as a technology in transition. It names three shifts. The first runs from task automation to strategic impact. The second runs from single-function pilots to cross-functional deployment. The third runs from incremental efficiency to fundamental shifts in how work gets done.

The consultant can place the client's one-department trial at the starting end of the second shift and present all three as the picture that Anthropic says emerged from the survey.